The financial model built in Task 2 of the initiating-coverage skill, in Anthropic's GitHub repository anthropics/financial-services, feeds three later tasks. Task 3 (Valuation) uses its DCF (discounted cash flow) inputs and projected financials. Task 4 (Charts) uses its data for revenue trends, margin charts and scenario comparisons. Task 5 (Report Assembly) uses its financial data for report tables and analysis.